A Claude Code user who earlier picked a compaction size, such as `500k`, may want the model's tuned window back. Another user may want to remove the size stored on a claude.ai account that cloud sessions pick up for the current model. Both needs are met by passing `auto` in place of a size, as in `/autocompact auto`, and in each case it acts on the model currently selected.